A robotics researcher runs Claude Code on a lab workstation, sometimes in the Claude Desktop app and sometimes in the terminal. He only ever works at that machine and wants none of its sessions showing up on his phone, whichever way he starts them.

Sessions reach other devices through Remote Control, and one setting blocks it for any session on the computer, including the CLI. He sets `disableRemoteControl` to `true` in `~/.claude/settings.json`:

```json
{
  "disableRemoteControl": true
}
```

This stops sessions from connecting. One exception remains: a session that was already connected when he saved the file can stay connected until he turns Remote Control off for it, which in Desktop he does with that session's **Remote Control** switch.